To find which service account a federation rule points to in the Claude API, read the rule's `service_account_id`, such as `svac_01SDCCSbTxrXDpWc1phhtcfK` with its `svac_` prefix, along with `service_account_name`. In the sample response from List Federation Rules (`GET /v1/organizations/federation_rules`), both fields sit beside `"type": "service_account"` in a nested object. The name of that object is `target`.